**`type` on an Agent Skill: file format, or something else?**

*For a spreadsheet Skill I was about to write `"type": "xlsx"`.*

That value belongs in `skill_id`. In a `container.skills` entry on the Claude Messages API, `type` identifies the source of the Agent Skill, and it has two values. Write `anthropic` for a pre-built Skill that Anthropic maintains, and `custom` for a Skill that you uploaded. One of each:

```python
{"type": "anthropic", "skill_id": "xlsx"}
{"type": "custom", "skill_id": "skill_01AbCdEfGhIjKlMnOpQrStUv"}
```

So the spreadsheet Skill is `anthropic` by type and `xlsx` by ID. Both fields are required in every entry, while `version` is optional.